**I figured a premium speed option would fall outside HIPAA eligibility. Is that the case for Claude's fast mode?**

It isn't. Fast mode on Claude Platform is eligible for HIPAA readiness. The applicable endpoint is `/v1/messages` with `speed: "fast"`, meaning a Messages API request that opts in to fast mode.

Fast mode runs the same model with a faster inference configuration, delivering up to 2.5x higher output tokens per second at premium pricing. It is offered on select models, as available or in research preview depending on the model, platform and API.

HIPAA and zero data retention (ZDR) are listed as separate items. Fast mode is eligible for both, and the ZDR status carries the note that restrictions apply to Covered Models.